**Since a Claude message thread remembers my system prompt and tools, it must remember my MCP servers and container as well. Can I drop those after turn one?**

It doesn't, so keep sending them. For a message thread (beta), the Claude API does not store MCP server URLs, MCP authorization tokens, or the container `id`. Every request that uses MCP servers needs `mcp_servers`, and every request that uses a container needs `container`, whether it creates or continues the thread.

Apart from the tokens, `mcp_servers` has to match what the create request sent, and so do the `skills` in `container`. The authorization token is the exception: it can change between requests, so you can supply a refreshed token midway without starting a new thread.